**Renewal of our MCP tunnel's server certificate (Claude Enterprise) stopped with `setup did not finish the change to a new CA`. Do I have to ask an Owner for a token every time this happens?**

That depends on who created the certificate authority (CA). If the setup component created it, run setup with a new token. If you created the CA, run setup again, and no token is needed. The message `run init first` is handled by the same rule.

When setup finishes, run the renewal a second time. Don't be surprised if it skips: it does so when setup already issued a new certificate.